**I've always treated roots as a core MCP client feature. Do I still just send `roots` in the capabilities?**

You can still declare it, but it is now deprecated. In Model Context Protocol (MCP) version 2026-07-28, the `roots` field of `ClientCapabilities` (the object describing what a client supports) is present if the client supports listing roots. Minimum baseline support is an empty object:

```json
{
  "roots": {}
}
```

As of protocol version 2026-07-28, `roots` is deprecated under SEP-2577. Deprecated doesn't mean removed: the field remains in the specification for at least twelve months, and MCP's deprecated features registry has more on it. The field is also optional, so a client that doesn't list roots omits it.